A presentation stored in Google Drive can be retrieved by Claude and improved with the user's packaged design standards. Two features cooperate in that task. Access to Drive comes from an MCP connector, a connection that enables an outside tool for Claude, and it has to be set up first. The design process applied to the presentation comes from a Claude Skill, which operates alongside tools enabled through connectors.